**What to do when a tool cannot run on its input**

Invalid or incomplete JSON gives a tool no usable arguments, so the client has no way to execute the call. This can happen in the Claude Messages API with fine-grained tool streaming, which delivers tool input without server-side buffering or validation. The right move is to tell Claude that the call failed, unless it is a strict tool call with a block that stayed open, which is omitted from the next request. The vehicle for that message is a `tool_result` block with `is_error` set to `true`.